`environment`, `soft_deny`, and `allow` are the three auto mode classifier rule lists that Anthropic's control plane can send with a session to a Claude Code self-hosted runner (public beta on Team and Enterprise plans). An admin of your organization may have written some of the entries.

* `environment`: an entry can make the classifier allow more as well as less.
* `soft_deny`: an entry blocks an action unless the user explicitly asked for it or an `allow` exception applies.
* `allow`: the exceptions to `soft_deny` entries.